The multiagent type `multiagent_20261001` comes with dynamic workflows (beta) on a self-hosted Claude Managed Agents server, unless the agent's definition turns them off. Dynamic workflows let the agent write a script that starts many agents, and the server runs that script in the background as a workflow run. The server has the feature on by default. An agent of this type needs no request to use it and can start a run on its own.